Watching his laptop's traffic while testing an official Claude Code plugin, Kwame sees that ten recorded events did not produce ten requests. He wonders when the data actually leaves.

Claude Code's `telemetry` mod queues each analytics row and sends rows in batches. A batch is one POST to the event-logging ingest, the endpoint that receives the rows. Three moments trigger a send:

- a few seconds after the first row was queued;
- at once, when a hundred rows are waiting;
- when the session ends.

Each POST uses the session's own credential, which the mod obtains with `$.session.authorize()`. The credential is resolved for each batch rather than once. The mod hooks `session.end` to send whatever still waits, so Kwame's last few events go out as he closes the session.